**Finance wants our Claude Opus 4.7 bill down, and one engineer wants `max` effort everywhere. How low or high should we really go?**

For most intelligence-sensitive workloads on Claude Opus 4.7, treat `high` as the minimum for `output_config.effort`, the setting that controls how many tokens Claude spends. Cost-sensitive workloads can step down to `medium`. Go up to `max` only when your evals show measurable headroom at `xhigh`, so applying it everywhere isn't justified without that evidence.

The same guidance carries over to Claude Opus 4.8. On that model, step down to `medium` or `low` only after you've measured that the lower level holds quality on your evals.